**How many places control the web tools?**

*I've been at this a while but lost track. Where are all the knobs for `web_search` and `web_fetch`?*

For Claude Managed Agents (beta), both tools run on Anthropic's servers, outside the sandbox, and up to three layers limit both of them. Each tool has its own domain list. Your organization's web search and web fetch settings in the Claude Console apply too. The third layer is conditional: in a `limited` cloud environment, the environment's allowed hosts also restrict both tools, even though neither runs in the container.

`web_fetch` carries one extra rule that is not a knob. It opens only URLs that have already appeared in the session.